**Q: If my MCP tool can answer in Markdown or JSON, what should actually differ between the two, beyond syntax?**

The two formats serve different readers, according to the SDK v2 guide in the mcp-builder skill (anthropics/skills repository). Markdown output is readable text meant for the model. It uses headers and lists, writes dates in human-readable form, shows display names followed by their IDs in parentheses, and leaves out verbose metadata.

JSON output is meant for programmatic use. It carries the complete data and keeps field names consistent. The caller selects one of the two through the tool's `response_format` argument, and gets Markdown when it doesn't choose.